A retired teacher likes the idea of an assistant ordering birdseed and gardening gloves, but he hesitates. He pictures mentioning an item in passing and finding a parcel at his door and a charge on his card.

Claude Duet with Link, Stripe's digital wallet, puts his approval ahead of any payment. Claude Duet is designed to ask him before each purchase, and it can't pay with Link until he approves the maximum amount in the Link app. In practice, he asks for the birdseed, Claude Duet finds it and asks him to approve, and he signs in to Link and approves the Spend Request, which is Link's request for permission to pay. Only then does Claude Duet submit the payment.

Link is offered only in Claude Duet, a research preview for Pro and Max plans in the US, and he needs a US payment method.